**We've been a Claude Enterprise customer for a while, and I figured the merged chat and Cowork experience stays off until an admin opts in. Have I got that right?**

That isn't how Anthropic described the rollout. When Unified Claude, its one experience for chat and Cowork, became generally available, Anthropic said that existing Claude Enterprise organizations would get it on by default on November 16. An admin who doesn't want that change has to act, by opting out for now with the "Keep disabled" option. Anthropic's wording, "for now", presents that opt-out as a temporary one. There is an exception to the default date: organizations with zero data retention for Claude Code, HIPAA, or customer-managed keys stay on their current setup.